Priya built a small tool that lets Claude book meeting rooms through her office's booking system, which needs a secret key. It works on her laptop, and she plans to share it with her team by rerunning her setup command with the key pasted in.

The tool is an MCP server, a program that gives Claude Code tools. Sharing it with everyone who clones the repository means running `claude mcp add --scope project`, which saves the server in `.mcp.json` in the project's root folder. Priya should leave `--env` off that command. At project scope, `--env` would write her API key into `.mcp.json`, which the team commits and everyone who clones the repository can read. She adds the server with no key:

```bash
claude mcp add --scope project rooms -- \
  uvx --from "mcp[cli]==2.4.0" mcp run path/to/server.py
```

She then names the key's environment variable, `${ROOMS_API_KEY}`, in the entry's empty `env` field.